# Sorting Drill: Which Platforms List Managed Agents for Multilingual Work?

Claude's multilingual support, its handling of input and output in many languages, is offered through two APIs: the Messages API and Managed Agents. Sort each platform into group A (both APIs listed) or group B (Messages API only), then check the key.

1. Amazon Bedrock (bedrock-runtime)
2. Claude Models on Google Cloud (Anthropic managed)
3. Microsoft Foundry
4. Claude Platform on AWS
5. Claude Models on Google Cloud (Google managed)
6. Claude API
7. Amazon Bedrock

## Answer key

**Group A contains items 2, 4 and 6.** Claude Platform on AWS covers all Claude models through the Messages API and Managed Agents. The Anthropic-managed offering on Google Cloud does likewise, giving it coverage identical to the Claude API's. Managed Agents is listed for multilingual support on these three platforms and on no others.

**Group B contains items 1, 3, 5 and 7.** These four platforms name the Messages API as their only API for multilingual support, and each covers all models through it.

## Common slips

Sorting by cloud provider produces wrong answers. Google Cloud appears in both groups, and the deciding detail is whether the offering is Anthropic managed or Google managed. AWS splits too: Claude Platform on AWS is in group A, whereas both Bedrock entries are in group B. The bedrock-runtime variant does not differ from Amazon Bedrock on this point, since Managed Agents is not listed for multilingual support on either.

**Bonus question:** which API appears on all seven platforms? The Messages API does.